Suppose an agency's identity provider has a small group whose people also belong to a large group, and the two groups should land in different Claude for Government organizations. The administrator adds the small group's rule ahead of the large group's rule, because the first match decides the organization. This routing of groups synced through SCIM provisioning (directory sync) is set up under Provisioning rules in the web portal.